A two-person team runs a recipe-planning app and keeps its Claude setup in Terraform. One developer cloned the repository on a new laptop and wants to be sure that she, her colleague and the build server all run the same release of the Anthropic Terraform provider. Her first idea was to write the release number in the team chat.

Terraform already keeps that record. Running `terraform init` picks the newest release of the Anthropic provider and writes the choice into a lock file named `.terraform.lock.hcl`. Once the team commits that file to the repository, every machine that checks out the code uses the recorded release. The pin holds until someone deliberately moves it forward:

```bash
terraform init -upgrade
```